**`scope` in Update Environment**

`scope` is the optional body parameter of the Claude API's beta Update Environment method that sets the visibility of an environment. It has two string values. With `"organization"`, the environment is visible to all accounts. With `"account"`, visibility is restricted to the owning account only. The parameter, which is also typed to accept null, is sent in the body of `POST /v1/environments/{environment_id}`.